**Q: Running Zoom on a Linux server with no display. Any catches?**

Two are listed in the "Known Limitations & Quirks" reference of the Zoom plugin, a partner-built plugin in Anthropic's knowledge-work-plugins repository.

The first concerns headless operation, which is running without a display attached. On Linux, that requires the X virtual framebuffer, known as Xvfb, for some features. The reference limits the requirement to some features and does not name them, so a headless setup may need Xvfb depending on what it does.

The second catch is the interface: according to the reference, UI customization on Linux is limited compared to other platforms. That matters if you expect to tailor the Zoom interface as far as you could elsewhere.